**Five error codes for bash code execution in the Claude Messages API**

Five strings make up the set of error codes for a bash code execution tool result in the Claude Messages API. They are `"output_file_too_large"`, `"execution_time_exceeded"`, `"too_many_requests"`, `"unavailable"` and `"invalid_tool_input"`. Code that handles each of the five covers every value that Anthropic defines for the type, whose name is `BashCodeExecutionToolResultErrorCode`.